The **Scopes** column lists what each Compliance Access Key may do on the Claude Compliance API. It appears in the **Keys** section of the API settings page in claude.ai, reached through **API** under **Organization settings**. That same section is where a Compliance Access Key is deleted. Console Admin API keys are managed elsewhere: the Admin keys page in the Claude Console (`platform.claude.com/keys/admin-keys`) lists them and is where they are deleted, and they have no selectable scopes.